A QA tester, Ingrid, files a bug against her team's chat importer: some human messages contain a text block with nothing in it, while older messages show no such gaps. She suspects data loss.

The importer reads from Get chat messages in the Claude Compliance API, `GET /v1/compliance/apps/chats/{claude_chat_id}/messages`, and the empty blocks have an explanation. A text block with `added_as_context` set to true was added to a human message as context for the assistant. When it holds the app's own notes for the assistant, the wording is not exported, so the block has an empty `text`. Other added text is exported and can include content that the user or their app chose.

Messages sent before 2026-10-09 behave differently: their notes are exported in full, and `added_as_context` is always false on them.